**Where do I declare that an org has no health data for Enterprise Frontier Safeguards?**

Use the Verification Portal at https://portal.anthropic.com. That is where your company confirms which of its organizations don't process protected health information (PHI). Anthropic stores a record of the confirmation, called the no-PHI record.

You may give the confirmation without treating it as its own task, because creating an organization or linking one in the Verification Portal usually includes it. The confirmation matters because, on Claude Platform, accepting the terms for Enterprise Frontier Safeguards (in beta) gives access only to organizations that don't process PHI.